Connector text kept in a file is a behavior found in some organizations, where Claude can pass connector text through a file instead of writing it in the conversation. In a remote session transcript from the Claude Enterprise Compliance API, the `tool_result` block then normally ends with additional `text` entries containing that text. Scan tool inputs and tool results alike. Transcripts of local sessions, which run on users' machines, do not include these entries.